An open-source maintainer runs a bot on incoming issues. Some issues need a two-line response pointing to a setting. Others need an actual code fix submitted as a pull request. He wonders whether everything arriving through the same queue must be started the same way.

Claude Managed Agents (beta) draws the line by what the request turns into. A request that becomes its own deliverable, such as a PR per issue, still gets an outcome in its session. An outcome is a task plus a rubric, sent as `user.define_outcome`, which a separate grader uses to score each iteration. A reply or a short answer gets no outcome and is handled with `user.message`.

The maintainer's router therefore branches. Issues that call for a pull request get a session with an outcome, and issues that call for a brief response get a plain message.